**Prompts once skipped as too small to cache**

An application may contain prompts that were never cached because they fell under the old size requirement: anything below 4,096 tokens on Claude Haiku 4.5, or below 1,024 tokens on Claude Sonnet 4, 4.5, 4.6 or 5. Review those prompts when adopting Claude Sonnet 5.6. A 600-token set of classification instructions, too short for all five of those models, now qualifies, while a 400-token one still doesn't. The setting behind this is the minimum cacheable prompt for prompt caching, which is 512 tokens on Claude Sonnet 5.6.